`files[]` is the exact name that each file part needs in a Create Plugin upload (`POST /v1/organizations/plugins`, part of the Claude Plugins API for Claude Enterprise organizations). The brackets belong to the name, and a part called plain `files` is not read. With cURL, a part looks like this:

```
-F 'files[]=@SKILL.md;filename=skills/review-pr/SKILL.md'
```

Here `@SKILL.md` is the file being sent, and `filename` gives its path within the Plugin.